# Events that move an end customer between retention workspaces on the Claude API

A platform whose end customers apply to Anthropic for zero data retention (ZDR) on Covered Models can treat routing as a short list of events. An end customer is a company that uses the platform's product, and each one has a user profile. The field to watch on that profile is `programs.efs.features.data_retention_exemption.status`. The two destinations are the workspace with ZDR and the workspace with 30-day retention.

| Event | Action |
|---|---|
| Status is missing, or has any value except `active` | Leave requests in the workspace with 30-day retention. |
| Status is `active` | Send requests through the workspace with ZDR. |
| Status is `active`, and the end customer serves Claude to its own customers | Send only its internal use through the ZDR workspace. Its other requests keep 30-day retention. |
| Status was `active` and no longer is | Move requests back to the workspace with 30-day retention. |
| The platform stops offering ZDR to this end customer | Tell the end customer, then move requests to the workspace with 30-day retention. |

The third row means that one approved end customer can have traffic in both workspaces at once. The platform needs to tell that company's internal requests apart from the ones made for its customers.

The last two rows end in the same workspace but start differently. In the fourth row, the trigger is the status: Anthropic can withdraw an approval, and a scheduled status check is how the platform catches the change. In the fifth row, the platform makes the decision, and the order is fixed, with the notice to the end customer coming before the traffic change.